**Debugging a page-load bug with Claude in an open tab**

*A JavaScript error fires as our dashboard loads. If I hook my automation to the already-open tab, will Claude spot it?*

Not that occurrence. The browser use tool's `read_console` and `read_network` members return console and network entries only from the moment your browser automation attached to the tab, so an error logged beforehand isn't reported. Attach first, then load or reload the dashboard so the error happens while you're capturing. Coverage is also limited by the automation itself: these members of `browser_toolset_20260801` report only what it is able to capture, so an empty result doesn't prove nothing happened.